Primary Owners and Owners are the people who can decide which members of their organization reach Anthropic's human support team, provided the organization is on the Claude Enterprise plan. They do this by configuring Support contacts, an Enterprise plan feature. A member who wants human support access arranged for a team would bring the request to an Owner or Primary Owner.